**When does my organization's Access Transparency log start to exist?**

*I'm writing a scheduled verification job and want to know what it will see on day one. An empty log of size zero?*

It will see `404` responses rather than an empty log. Enabling Access Transparency does not create the transparency log (a beta feature read through the Compliance API). Anthropic creates it when the first Access Transparency event is recorded for your organization after enablement. Before that first event, every transparency log endpoint returns `404`, and that includes the endpoint serving verifier keys. Build your job so that a `404` during this initial period is read as "no log yet" rather than as a failed verification, and let it try again on its next scheduled run.